The `trigger` of a `compact_20260112` edit sets the input token count at which threshold compaction (beta) begins summarizing older context on the Claude Messages API. Its default is 150,000 tokens, and the value must be at least 50,000. This Python SDK argument to `client.beta.messages.create`, sent with `betas=["compact-2026-01-12"]`, lowers it to 100,000:

```python
context_management={
    "edits": [
        {
            "type": "compact_20260112",
            "trigger": {"type": "input_tokens", "value": 100000},
        }
    ]
},
```